Looking things up on the websites that the Claude Science plugins list involves two settings in Claude. Permission for the lookups comes from **Allow plugin-listed web requests**, and leaving it off limits what the plugins can do. Reaching those sites additionally requires **Use the internet while making files**, which is the same setting that allows Claude to install packages. Both belong on the checklist during Claude Science setup.